**Session states that block cleanup: `running`, and `idle` with a queue**

`running` sessions on a restored self-hosted Claude Managed Agents server refuse archive and delete alike, while an `idle` session holding a queued message can refuse the archive. Pause the session's agent and retry when it shows `paused`. Interrupting the session is the wrong fix, since the agent can then answer a queued message again. After the final archive and delete, unpause that agent if you read the paused-agent list before the restore and neither noted nor archived it.